The security center in Claude Enterprise covers Claude for Microsoft 365, according to an entry Anthropic posted in the Claude changelog on December 16, 2026. With this change, Claude Enterprise admins can review the security controls for Claude in Excel, Word, PowerPoint, and Outlook. Those controls appear in the security center alongside the organization's other Claude settings.